**Your server loses Claude's request during sign-up**

During the beta flow of sign-up from your connector, a person clicks **Continue with Claude**, comes back to your server, and the request from Claude can no longer be found. Servers that start a fresh session at login need to move the request into that new session. The session cookie is the other place to look: replace a `SameSite=Strict` setting with `SameSite=Lax`.